**Worked example: rearranging a Claude Code prompt with the keyboard**

A developer has typed this draft into the Claude Code interactive prompt and wants the second sentence to come first:

```
Then update the tests. Refactor the parser.
```

1. With the cursor placed just before `Refactor`, the developer presses `Ctrl+K`. This deletes from the cursor to the end of the line and stores the deleted text for pasting.
2. `Ctrl+A` moves the cursor to the start of the current line.
3. `Ctrl+Y` pastes the text most recently removed by a word or line deletion shortcut such as `Ctrl+K`, `Ctrl+U` or `Ctrl+W`. The sentence about the parser now opens the prompt, and the developer types a space after it.
4. `Ctrl+E` sends the cursor to the end of the line to continue writing.

The opposite cut works too. `Ctrl+U` deletes from the cursor back to the start of the line and also stores the text, so the first sentence could have been cut and pasted at the end. On macOS, terminal emulators including iTerm2 and Terminal.app map `Cmd+Backspace` to `Ctrl+U`.

If the wanted text was deleted earlier than the latest cut, pressing `Alt+Y` after `Ctrl+Y` cycles through previously deleted text. On macOS, `Alt+Y` needs Option configured as Meta in the terminal.

A wrong keystroke can be reversed with `Ctrl+_` or `Ctrl+Shift+-`, which undoes the last input edit and restores both the previous text and the cursor position.

In multiline input, `Ctrl+A` and `Ctrl+E` go to the start and end of the current logical line, and repeating `Ctrl+U` clears across lines.